Patients of a physiotherapy clinic will soon meet their therapists by video on their phones. The clinic's technical lead asks what deserves the most care when the app turns on a patient's camera and microphone.

The Zoom Plugin, a partner-built Claude plugin for planning, building and debugging Zoom integrations, addresses this in its Video SDK skill. The React Native reference there lists a "Telehealth/support app" among its high-level scenarios. It describes the app as joining secured sessions from mobile clients, and it instructs builders to "Apply strict camera/mic permission and consent handling."

For the lead, that produces two items in the plan for the Zoom Video SDK for React Native build: the phone app joins secured sessions, and both permission and consent for the camera and microphone are handled strictly. The same scenario covers support apps. The plugin lives in the anthropics/knowledge-work-plugins GitHub repository.